**Our secrets already live in a vault with its own rotation. Does the Claude Managed Agents Kubernetes chart force us to put the environment key in Helm values?**

No. The `cma-sandboxes` chart takes only the name of the Secret, in `environment.secretName`, so the key can stay in your vault under its audit and rotation. Skip the manual `kubectl create secret` step and have the External Secrets Operator, or a tool like it, write a Secret of that name into the sandbox namespace. It must hold three keys: `ANTHROPIC_ENVIRONMENT_KEY`, `ANTHROPIC_ENVIRONMENT_ID` and `ANTHROPIC_BASE_URL`.

Rotation needs one more action from you. The dispatcher, the only pod that mounts the Secret, reads the key when it starts, so restart the dispatcher after the key changes.